**Pumping messages for the Zoom Meeting SDK without busy-waiting**

A pause of 100 milliseconds between passes keeps the message loop for a Zoom Meeting SDK for Windows application from busy-waiting. Before that pause, the loop removes every pending message and hands it to `TranslateMessage` and then `DispatchMessage`. The exception is `WM_QUIT`, which flips the `g_exit` flag to true and leaves the inner loop, so the outer loop ends. The Zoom plugin's zoom-meeting-sdk-windows skill supplies this `PeekMessage` pattern.

```cpp
while (!g_exit) {
    while (PeekMessage(&msg, NULL, 0, 0, PM_REMOVE)) {
        if (msg.message == WM_QUIT) {
            g_exit = true;
            break;
        }
        TranslateMessage(&msg);
        DispatchMessage(&msg);
    }
    std::this_thread::sleep_for(std::chrono::milliseconds(100));
}
```